Tropic's tool set for Claude has four entries named for contracts and redundant spending. On the contract side, its Claude marketplace listing shows `list_contracts` and `query_contract_documents`. For redundant spend, it shows the pair `list_redundant_spend` and `get_redundant_spend`. These four are among 14 tools in the listing, whose tagline is "Save money on Software + AI contracts".